A dashboard for small farms lets each customer attach a hosted weather or market-price provider. The developer plans to label each connection by copying its host and port, and wants a labeling scheme that will not cause rejected requests.

The label is the server `name` in the MCP connector, the beta feature that connects the Messages API to remote Model Context Protocol servers. On Claude Opus 5.6 and Claude Sonnet 5.6, an empty name, an overlong name or one with an unsupported character such as a colon returns a 400 error with code `mcp_server_name_invalid`. A short name built from ASCII letters, digits, hyphens and underscores avoids it, and `example-mcp` is one such name. The address goes in `url`, and the toolset repeats the name:

```json
{
  "mcp_servers": [
    {"type": "url", "url": "https://example.com/sse", "name": "example-mcp"}
  ],
  "tools": [{"type": "mcp_toolset", "mcp_server_name": "example-mcp"}]
}
```